**Can the Admin API make someone an owner in Claude Enterprise?**

*We automate onboarding and offboarding for Claude Enterprise. I figured an Admin API key could promote a team lead to owner, or remove an admin who is leaving. Is that right?*

Neither action is possible through the API. For Claude Enterprise, the Admin API can assign just two organization roles, `user` and `managed`, and that holds both when you create an invite and when you update an existing member's role.

The administrative roles, `owner`, `membership_admin` and `primary_owner`, are assigned in claude.ai organization settings. Members who hold one of them can't be modified or removed through the API. On `POST /v1/organizations/users/{user_id}`, trying to assign an administrative role returns 400, and so does trying to change someone who already has one. Have your automation flag those cases instead of attempting the call.